# Maintenance note: attaching a second user-assigned identity to a VM that calls Claude

A Python job on an Azure VM reaches the Claude API with a managed identity token from Microsoft Entra ID. The VM is about to receive another user-assigned identity, so the token request must say which identity it wants by adding `client_id=<IDENTITY_CLIENT_ID>`. Without it, the request silently falls back to a system-assigned identity if one is enabled and then fails the federation rule's `oid` match. If none is enabled, the request fails outright.

The updated provider adds the parameter on both branches:

```python
import os

import requests


def fetch_entra_token() -> str:
    params = {"resource": "api://<APP_ID>", "client_id": "<IDENTITY_CLIENT_ID>"}
    if endpoint := os.environ.get("IDENTITY_ENDPOINT"):
        response = requests.get(
            endpoint,
            headers={"X-IDENTITY-HEADER": os.environ["IDENTITY_HEADER"]},
            params={"api-version": "2019-08-01", **params},
            timeout=5,
        )
    else:
        response = requests.get(
            "http://169.254.169.254/metadata/identity/oauth2/token",
            headers={"Metadata": "true"},
            params={"api-version": "2018-02-01", **params},
            timeout=5,
        )
    response.raise_for_status()
    return response.json()["access_token"]
```

`<APP_ID>` is the client ID of the Claude API audience app registration. On this VM the `else` branch runs and calls Azure Instance Metadata Service (IMDS). The first branch serves App Service, Functions and Container Apps, with a different header and API version.

The Anthropic Python SDK wiring stays as it was. The function object is passed uncalled, as `WorkloadIdentityCredentials(identity_token_provider=fetch_entra_token, ...)`. The SDK exchanges the result at `POST /v1/oauth/token` and invokes the function again for each refresh, so no exchange code needs editing.

Jobs in other languages supply the Entra token through their own option: TypeScript `identityTokenProvider`, PHP `identityProvider`, C# `IdentityTokenProvider`, Go `option.WithFederationTokenProvider()`, Java `IdentityTokenConfig` and Rust `.identity_token()`. The repeat call on refresh applies where the option takes a token provider.